To rerun a five-item test of your own work at any time, you want one short command that works in any Claude chat. The output should be a table that marks every item pass or fail and gives the reason, produced after Claude has answered and graded all five. Saving the personal benchmark as a skill, triggered by typing "run my benchmark," provides this, as taught in Claude Academy's beta course "AI Fluency for Scientists."